Every month a wedding-planning platform compares this month's list of Claude conversations against last month's. Chats that staff say they deleted are still listed, while some cloud agent sessions vanish without any marker. The developer suspects a bug in one of the two lists.

Both results are how the Claude Compliance API reports deletion, and the comparison needs a separate rule for each type:

| Item | In the list | Content |
| --- | --- | --- |
| Chat deleted by a user in claude.ai | Listed, `deleted_at` populated | Not returned |
| Deleted remote session (a session in the cloud) | Not listed | Messages endpoint returns 404 |

For chats, the job reads `deleted_at` to detect a deletion. For remote sessions no listed entry remains to inspect, so the job works from its own saved IDs. Keeping the text of either one requires exporting it before it is deleted.